A developer who already maintains a Model Context Protocol (MCP) client or server does not have to modify it because interactive UI support was proposed for MCP. Existing implementations keep working as they are, since the feature is an optional addition to the core protocol. The extension is MCP Apps, defined in SEP-1865 (created 2025-11-21). That proposal is Final and historical, and the current MCP specification holds the authoritative requirements.